More than 10 billion visits a year reach the website of one of the world's largest banks, and each visit produces a steady stream of signals, according to Puneet Mehta. Frontier models, he argued, have latency and economics that were not designed for continuous reasoning at web speed and scale. His company therefore tuned when and how such a model reasons, sparing it a pass through the bank's whole business context at every change. Mehta is Founder and CEO of Netomi, which he said was bringing that bank its Agentic Digital Experience, ADX.